A finance analyst at a retail chain, Arjun, prepares a quarterly breakdown of what each team spends on the Claude API. The teams work in separate Workspaces in the Claude Console, and he has been emailing five team leads to collect their numbers in a spreadsheet.

The organization-level Billing role removes that round of emails. Holders of the Billing role at the organization level can view cost, usage, and limit values across all Workspaces. Once an Admin assigns him that role, Arjun can read each team's figures himself, including limit values. The role also lets him manage billing details and use the playground. It has one stated exclusion to keep in mind: Billing cannot access the Claude Code workspace in the organization.